Workspaces give a linked Claude Console organization a way to cap a single project. Since all usage of covered products (the Claude API, Claude Managed Agents, the Claude Agent SDK, and the playground) draws from one balance of credits included with a Claude Max, Ultra, or Team plan, a project that needs a ceiling should get its own workspace. Set that workspace's spend limit to cap the project's spending.